`drop_block_probe.py` is the probe script that replays captured Claude API requests to find preserved-thinking breaks, meaning history edits that invalidate earlier thinking blocks. It identifies each dropped block by the block itself and still keeps the path in its record. For every conversation it produces a summary containing `first_break_turn`, `distinct_dropped_blocks` and the patterns seen. The value of `distinct_dropped_blocks` represents the turns of reasoning that the conversation lost.